At a design agency, Sofia is writing a TypeScript deployment script. It has to register the reusable capabilities that her team prepared for Claude, check what is already registered, inspect one entry and drop those that nobody uses.

The Skills resource in the Anthropic TypeScript SDK, `client.skills`, has four methods that match these tasks. `create` posts to /v1/skills and returns a `Skill`. `list` is a GET on that same path and returns a `SkillsPageCursor`. The other two address one skill at /v1/skills/{skill_id} and take its ID first: `retrieve` uses GET and returns a `Skill`, and `delete` uses DELETE and returns a `DeletedSkill`.

```ts
client.skills.create({ ...params })            // -> Skill
client.skills.retrieve(skillID, { ...params }) // -> Skill
client.skills.list({ ...params })              // -> SkillsPageCursor
client.skills.delete(skillID, { ...params })   // -> DeletedSkill
```